Custom tools in Claude Managed Agents (beta) are functions that you declare on the agent but execute yourself. Their code is not transferred to Anthropic when you migrate from the Claude Agent SDK, and it goes on running in your process. Dispatch is the part that differs. The Agent SDK invokes functions marked with `@tool` (TypeScript: `tool()`) automatically, whereas a Managed Agents client reads each `agent.custom_tool_use` event, calls the function and sends the result explicitly.

```python
for event in stream:
    if event.type == "agent.custom_tool_use":
        result = get_weather(**event.input)  # runs in your Python process
```